**Q: I'm new to the Claude API and writing a parser. When I list spend limit increase requests, do I get a bare JSON array?**

You get an object rather than a bare array. The response of the beta endpoint `GET /v1/organizations/spend_limit_increase_requests` has two top-level fields. The first, `data`, is an array of `BetaSpendLimitIncreaseRequest` objects, each one a spend limit increase request, ordered most recent first. The second, `next_page`, is a string or null, so your parser has to accept both. When it is a string, it is an opaque cursor that goes in the `page` query parameter to fetch the next page. Loop over `data` for the requests themselves and read `next_page` for pagination.